Editing a prompt for tone or brevity can remove the part that works. In the system prompt text that discourages Claude Fable 5.1 from stopping early, the part to protect is the beginning, where the model learns that the user isn't watching: "You are operating autonomously. The user is not watching in real time and cannot answer questions mid-task, so asking 'Want me to…?' or 'Shall I…?' will block the work." That start of the autonomy block carries much of the effect, and Anthropic advises keeping it as written.